The Messages API is the part of Claude Platform that gives direct access to Claude models. It is best for single-turn responses and low-level control. Three responsibilities stay with the developer who uses it: writing the tool loop that drives an agent, managing the conversation history, and bringing a sandbox of their own. Claude Managed Agents is the alternative that runs the loop, tools and sandbox instead.